`Tool` and `Tool.InputSchema` are the types used for strict tool use in the Claude API Java SDK. The feature is non-beta, which means that requests go through `client.messages()` and use the types in `com.anthropic.models.messages`. That package has its own `MessageCreateParams`, separate from the class of the same name in `com.anthropic.models.beta.messages`, and the non-beta one is the right import for a strict tool request.